**Worked example: matching requests to the Stack Internal plugin's search component**

The Stack Internal plugin, made by Stack Exchange, Inc. and listed in the Claude marketplace under Reference docs, includes a component named `search`. Its description on the listing reads: "Search Stack Internal when the user asks about their organization's knowledge, policies, technical decisions, or documentation, or explicitly asks to look something up in Stack Internal."

That sentence sets out two routes to a search. The first depends on the topic of the question, and the second depends on the user naming Stack Internal directly. The illustrative requests below show how each route applies.

1. "What is our policy on code review?" This asks about a policy of the user's own organization, so it fits the first route.
2. "Why did our team choose this database?" The question concerns an organization's technical decision, another of the listed topics.
3. "Where is the documentation for our deployment process?" Documentation belonging to the organization is covered as well.
4. "Look up onboarding in Stack Internal." Here the user explicitly asks for a lookup in Stack Internal, which meets the second route on its own.

Alongside `search`, the plugin includes two MCP (Model Context Protocol) connections. The one called Stack Internal MCP US points to `mcp.stackinternal.com`, and the one called Stack Internal MCP EU points to `mcp.eu.stackinternal.com`.